A software company's counsel learns that the business misusing its logo also buys its product every year. Sales is nervous, and counsel wonders whether to draft a letter at all.

In the cease-desist skill of Anthropic's ip-legal plugin (claude-for-legal repository), Step 3 of send mode asks about the relationship with the recipient, because it changes tone, approver and whether to draft without escalation. A competitor, direct or adjacent, gets the standard posture, as does a stranger or random infringer. For a reseller or channel partner, the tone adjusts and the soft-letter path is considered. For a former licensee, ex-employee or former partner, contract provisions likely apply and are cited. A current customer or partner triggers automatic escalation per the practice profile, flagged before drafting. This company's recipient is a current customer, so escalation is flagged first.